**Sending a user message to a Managed Agents session from Ruby**

A user message written as a hash needs two labels in Claude Ruby SDK v2: `"user.message"` for the event and `"text"` for the content block inside it. Neither is supplied for you, even though the `type:` keyword of the beta method `client.beta.sessions.resources.add` gained a default in v2 and may be skipped. Pass the session ID and the labeled hash to `client.beta.sessions.events.send_`:

```ruby
event = {type: "user.message", content: [{type: "text", text: "Hello Claude!"}]}
client.beta.sessions.events.send_(session.id, events: [event])
```